The item named e2e, included in the E2e plugin on the Claude plugin marketplace, writes, migrates, runs and debugs end-to-end tests with e2e. The plugin's listing names four targets for those tests: web, mobile, desktop and Electron. The tests mix agent.act goals with locator assertions. Beyond handling tests, the e2e item also drives apps live over e2e mcp.